After risk detection has been running on a self-hosted Claude Managed Agents server, you might want to add an agent to the review, drop one from it, or end the checks. To revise the list of reviewed agents, use **Select agents** in the console. To bring the checks to a halt, use **Turn off risk detection**. Both options appear when you click **More actions** (⋯).